Token counting carries the status "unconfirmed" for two models on Amazon Bedrock: Claude Fable 5.2 and Claude Mythos 5.2. Unconfirmed means that it was verified neither as working nor as unsupported. Bedrock as a platform has token counting at GA, but that general status does not decide the matter for these models, which Bedrock serves on the `bedrock-runtime` endpoint only.